Five asset lines, each pulled from another statement or schedule, make up the asset side of the model. Three are current: Cash, taken from ending cash on the cash flow statement, plus Accounts Receivable and Inventory, both drawn from the working capital schedule. Two are non-current: net PP&E (property, plant and equipment) from the D&A schedule, and the Deferred Tax Asset for NOL (net operating loss) from the NOL schedule. This is the asset layout prescribed by the formula reference of the 3-statement-model skill in Anthropic's anthropics/financial-services repository.